**Q: I'd like to debug by removing plugins from a Claude Tag Bundle one at a time and restoring each. Safe?**

Not always, because a removal can be hard to undo. The Claude Tag API (beta, Claude Enterprise organizations only) can't add some removed plugins back to a Bundle. A plugin that's limited to a group of members is one example.

The risk is larger for organizations with restricted changes, a group that includes organizations that store data outside the US. They might be unable to add any plugin back. Before leaving an ID out of `plugin_ids`, check whether the plugin or your organization falls into one of these cases. Each update can also end a running session in a channel that uses the Bundle.